A reload message that predates the setup run doesn't count when you change the certificate authority (CA) of a Claude Enterprise MCP tunnel on Docker Compose. Keep reading the proxy's log from the deployment directory for up to 2 minutes; with no fresh line by then, the fallback is creating the proxy and tunnel client containers again. Remember, too, to copy the new certificate to every added host.

```bash
docker compose logs --since 1h mcp-proxy
```

The line that signals success, when its time falls after setup ran, reads `TLS certificate reloaded`.